**Q: One of our researchers wants to store her own API key for a site that a Claude Science plugin lists. How do I allow that as an admin, and will it work everywhere?**

Turn on **API keys for plugins** in **Organization settings > Capabilities**. Members can then save their own API keys for sites that plugins list.

It won't work everywhere. Saved keys work only for code that runs in the cloud, which is where Claude Science (beta) in Claude runs code by default. Code that runs on her own computer through the Claude desktop app, or on a connected lab server or cluster, can't use the saved key.